**`left_click` in the computer toolset**

`left_click` is an action in the computer toolset of the Claude API's beta Messages endpoint. A call to it takes the form of a `BetaComputerLeftClickToolUseBlock`, whose `input` has the type `BetaComputerLeftClickInput`. The action clicks the left mouse button at the specified (x, y) pixel coordinate. When `coordinate` is omitted, the click lands at the current cursor position instead.

```
BetaComputerLeftClickToolUseBlock
  type: "tool_use"
  input: BetaComputerLeftClickInput
  name: "left_click"
  toolset_name: "computer"
```